**`limit=5` on artifact analytics, but I got more than five rows. Why?**

You most likely sent an ungrouped request. On the Claude API's beta Get Artifact Activity endpoint (`GET /v1/organizations/analytics/artifacts`), `limit` sets the maximum rows to return, with a range of 1 to 1000 and a default of 100. It serves as the page size only when `group_by[]` multiplies the cube, which is the breakdown by `artifact_type` and `is_shared`. Without grouping, that cube is finite and comes back in full.

Here `limit` does control the page size:

```bash
curl -G https://api.anthropic.com/v1/organizations/analytics/artifacts \
    -H "Authorization: Bearer $ANTHROPIC_API_KEY" \
    -d 'date=2026-09-01' \
    -d 'group_by[]=user_id' \
    -d 'limit=5'
```